Testing a financial assumption while leaving the plan of record unchanged is possible for Cube customers working in Claude. The approach is to make a duplicate of a scenario and try the assumptions there. This scenario modeling is provided by the Cube MCP server, found in the Claude marketplace as Cube Software, and `duplicate_scenario` is among the tools it exposes.